A game studio's tools engineer, Tomás, added a second-pass scoring model to his internal code search, but he feeds it bare snippets. A ten-line helper named `update` tells the scorer almost nothing about which system it belongs to.

He already stores a generated description for each chunk, because he uses Contextual Embeddings, which add relevant context to each chunk before embedding. The Claude Cookbook guide "Enhancing RAG with contextual retrieval" (September 13, 2024) sends that context to the reranker too. In its Python code, every document passed to Cohere's `rerank-english-v3.0` is the original chunk, a blank line, then `Context: ` and the generated text:

```python
documents = [
    f"{res['metadata']['original_content']}\n\nContext: {res['metadata']['contextualized_content']}"
    for res in semantic_results
]
```

Here `semantic_results` holds the candidates returned by the vector search. With both parts in hand, the reranker has richer information for judging relevance.